A QA tester wants the Jira Cloud tickets whose title mentions "login" and that nobody has picked up. An exact match on the title would not work, and she is unsure how to ask for "no one assigned".

JQL, Jira's query language, handles both with operators. The jira-api skill in claude-tag-plugins lists them: the comparisons `=`, `!=`, `>`, `>=`, `<` and `<=`; `IN` and `NOT IN`; `~`, which means contains, and `!~`; `IS EMPTY` and `IS NOT EMPTY`; and `WAS`, `WAS IN`, `WAS NOT IN` and `CHANGED`.

Her search needs `~` on the `summary` clause and `IS EMPTY` on `assignee`. With `PROJ` as a placeholder project key:

```
project = PROJ AND summary ~ "login" AND assignee IS EMPTY
```

Switching to `IS NOT EMPTY` would show the login tickets that already have an owner.